Organizations that use Claude through Google Cloud (Anthropic managed) register an OpenTelemetry collector at a project-scoped address rather than at `api.anthropic.com`. The familiar telemetry destinations path is appended after a prefix made of the project, `locations/global`, and `claudeOrganization/invoke`. Posting to this URL on `claude.googleapis.com` is how Create a Telemetry Destination is called on that platform:

```bash
curl https://claude.googleapis.com/v1/projects/$ANTHROPIC_GOOGLE_CLOUD_PROJECT/locations/global/claudeOrganization/invoke/v1/organizations/telemetry_destinations \
    -H 'Content-Type: application/json' \
    -H 'anthropic-version: 2026-10-21' \
    -H "Authorization: Bearer $(gcloud auth application-default print-access-token)" \
    -d '{"endpoint_url": "https://gateway.example.com", "workspaces": {"type": "all"}}'
```